A pharmacist moving to Idaho reads through the state's Medicaid Provider Guidelines and wonders where the pharmacy material went. The `STATES.md` checklist in the fraud-detection skill of Anthropic's anthropics/healthcare repository, which logs each state's Medicaid policy site, describes a carve-out, meaning a service handled outside the main manual index. Idaho's pharmacy is carved to a pharmacy benefit manager (PBM) at idaho.fhsc.com, separate from the 23 per-service Provider Guidelines PDFs on the Gainwell SharePoint site.

Other rows record carve-outs too. Wyoming's pharmacy is also carved to a PBM, and its waivers for home and community-based services (HCBS) are on health.wyo.gov instead of the Acentra portal. In Alaska, HCBS/PCS falls under DSDS and does not appear on the index of about 45 billing-manual PDFs.